`/discord:configure <token>` saves a bot token for the Discord plugin in Claude Code. The skill trims whitespace from the argument and creates the state directory. It reads any existing `.env`, updates or adds the `DISCORD_BOT_TOKEN=` line with no quotes around the value, and preserves the other keys. It then restricts the file's permissions because the token is a credential. Finally it confirms and shows the same status report as the no-argument form.

```bash
mkdir -p ~/.claude/channels/discord
chmod 600 ~/.claude/channels/discord/.env
```